Jonas exports Claude Code metrics from all his projects through his user settings. One scratch repository floods his dashboard with noise, and he has been editing his personal file each time he opens it.

A single entry in that repository's `.claude/settings.local.json` replaces the routine:

```json
{
  "env": {
    "OTEL_METRICS_EXPORTER": "none"
  }
}
```

From Claude Code v2.1.282, project and local settings can't set most OpenTelemetry variables, but values that turn something off still apply. Those values are `none` for `OTEL_LOGS_EXPORTER`, `OTEL_METRICS_EXPORTER`, and `OTEL_TRACES_EXPORTER`, and an off value such as `0` for `OTEL_LOG_USER_PROMPTS`, `OTEL_LOG_TOOL_CONTENT`, and `OTEL_LOG_TOOL_DETAILS`. Such a value overrides the same variable in user settings.

It doesn't override a value set by the environment Claude Code starts from, a `--settings` file, or managed settings. If Jonas exported the variable in his shell, the shell's value would win.